**What's the block between the `---` lines at the top of a Claude skill's `SKILL.md` for? How does Claude know when to use the skill?**

That block is the frontmatter, and it names and describes the skill through two fields, `name` and `description`:

```markdown
---
name: brand-guidelines
description: Apply Acme Corp brand guidelines to presentations and documents, including official colors, fonts, and logo usage.
---
Use these guidelines whenever you produce a document or deck for Acme.
```

Claude reads the `description` to decide whether the skill applies to the task at hand, so in this example a request for an Acme presentation would match. Everything after the closing `---` is the body, which holds the instructions Claude follows once it has decided the skill applies.